An elevator-maintenance firm runs a long-established Google Cloud organization with many rules. Its engineer applies Anthropic's Terraform file for a storage bucket, sees a refusal, and reruns the command unchanged several times without progress.

Something must change before the next run, and the error shows what. The file sets up customer-owned storage, part of Enterprise Frontier Safeguards (beta), on Google Cloud Storage. The engineer should look at what was refused.

- **A grant to an Anthropic account or to Cloud Storage.** Allow those accounts, then run `terraform apply` again.
- **The key or the bucket, refused by an organization policy.** Check the organization's other policies, then apply again.

A new project is a separate case: there, a refused grant or bucket calls for a 10-minute wait before reapplying. After a successful apply, wait 10 minutes for the grants to take effect, then click **Test setup** in the Claude Console.